**Getting a value from an MCP resource URI into a Python function**

A function that serves one document from a Model Context Protocol (MCP) server needs to know which document the client asked for, yet it contains no URI-parsing code. It declares an argument with the same name as the placeholder in the URI, and the MCP Python SDK extracts the value and supplies it as a keyword argument. This automatic handling applies to templated resources, the type with parameters in the URI.

```python
@mcp.resource("docs://documents/{doc_id}", mime_type="text/plain")
def fetch_doc(doc_id: str) -> str:
    ...
```

Here the placeholder `{doc_id}` fills the argument `doc_id`.